**Decision guide: finding relevant chunks for Claude on Vertex AI**

A retrieval-augmented generation (RAG) system that uses Claude on Google Cloud's Vertex AI has to select the document chunks that go into the prompt. Two decisions shape that part of the system.

**Decision 1: keyword search or semantic search?**

Traditional keyword-based search looks for the words of the question in the chunks. Its weakness shows when vocabulary and meaning diverge. Suppose a user asks, "How many bugs did engineers fix this year?" The word "bug" may appear in a medical chunk, while the chunk about software speaks of "infection vectors" instead.

Semantic search handles meaning directly. It uses text embeddings, which are numerical representations of meaning, for the question and for each chunk, so it can surface conceptually related content whose exact words don't match the question. It is also the most common approach to this step in RAG pipelines. Choose it when users may phrase questions differently from the way the document is written.

**Decision 2: which model creates the embeddings?**

Claude is not an option for this task, because it can't generate embeddings directly. A specialized embedding model has to do that work alongside Claude. On Vertex AI, the Claude Academy course on Claude with Google Cloud's Vertex AI uses `text-embedding-005`.

**Resulting division of work**

- `text-embedding-005` turns the question and the chunks into embeddings.
- Semantic search uses those embeddings to identify the relevant chunks.
- Claude receives a prompt that contains the question and the selected chunks.